**Q: Porting some Claude API code to Java, and the compiler stops at `MessageCreateParams.builder().effort(...)` with "cannot find symbol". Which import am I missing?**

The problem is where the call sits. In the Claude Java SDK, `MessageCreateParams.Builder` has no `.effort()` method. Effort, the setting that controls how deeply Claude thinks, lives inside a separate `OutputConfig` object that you pass to `.outputConfig(...)`. Import `com.anthropic.models.messages.OutputConfig` and pick one of five constants: `LOW`, `MEDIUM`, `HIGH`, `XHIGH` or `MAX`.

```java
import com.anthropic.models.messages.MessageCreateParams;
import com.anthropic.models.messages.OutputConfig;

MessageCreateParams params = MessageCreateParams.builder()
    .model("claude-opus-5-6")
    .maxTokens(16000L)
    .outputConfig(OutputConfig.builder()
        .effort(OutputConfig.Effort.HIGH)
        .build())
    .addUserMessage("Explain the tradeoffs of a write-ahead log.")
    .build();
```